**A long-running session keeps calling tools without asking, an hour after I changed its agent's permission policy. How long is the propagation delay?**

Waiting won't help, because there is no delay to wait out. In the Claude Managed Agents beta on Amazon Bedrock, an update to an agent's permission policy, the setting that determines whether tool calls need approval, doesn't reach sessions that already exist.

To enforce the new policy, archive the session and start a new one in its place. Do that for each existing session of the agent. If a coordinator lists the agent, archive the coordinator's existing sessions as well, and update the coordinator to name the agent's new version before starting replacements. Also confirm that the new sessions neither name an older agent version nor override the agent's tools.